**I thought the wildfire widget in the Tomorrow.io Weather MCP App gave a danger rating for one spot and nothing else. Am I remembering that right?**

That undersells it on two counts. The Fire Risk Index widget in the Tomorrow.io Weather MCP App covers up to 6 locations rather than only one, and it shows wind conditions as well as wildfire danger. The danger measure it reports is the Fire Weather Index. The app's Claude marketplace listing gives "Is there wildfire risk near me?" as an example prompt and says Claude renders the right widget automatically, so a plain question about wildfire risk is the intended way to use the app for this subject.